**Is key replacement different for Console and Enterprise admin keys?**

*Question:* I look after both a Claude Console organization and a Claude Enterprise organization. I assumed I'd need two separate rotation runbooks for their Admin API keys. True?

*Answer:* One runbook covers both. Admin API keys, which let a program manage and report on an organization, come as Console Admin API keys and Enterprise Admin API keys, and either kind is replaced in the same three steps:

1. Create a new key.
2. Switch your program to it and check that its calls succeed.
3. Delete the old key.

The details inside the steps vary. Creation follows the procedure for each type of organization. Deletion happens on the Admin keys page in the Claude Console for a Console key, and on the API settings page in claude.ai for an Enterprise key.